**Our recon shows a break and nobody on my team can say where it came from. Does Claude's Fund Admin plugin have anything that digs into a single mismatch like that?**

That is the job of `break-trace`, one of the skills in the Fund Admin plugin. A break is an item on which the two sides of a reconciliation disagree, and this skill root-causes it to the source transaction or posting. It starts from the break row and follows the audit trail back to the originating entry on each side. It then states what differs between the two and why. The same plugin has a separate skill, `gl-recon`, that surfaces breaks between general ledger and subledger and classifies them by likely cause, whereas `break-trace` follows a break back to its origin.